A regional bus operator signs certificates for its internal machines with its own authority. A developer connecting a timetable agent to the route-planning tools wonders whether to permit the host now and sort out certificates later.

Self-hosted Claude Managed Agents calls for the opposite order. The route planner is a Model Context Protocol (MCP) server, which gives agents tools for another system. When your own certificate authority signed an MCP host's certificate, the steps are:

1. Save the authority's certificate as `ca.pem`.
2. Give it to the self-hosted server. Kubernetes installs use a ConfigMap named by `server.trustedCA.configMapName`, and Docker Compose installs use the file named by `SSL_CERT_FILE` in `.env`.
3. Allow the host in the settings file and apply that change.

The file to save is the certificate of the authority that did the signing, so the developer asks the infrastructure team for that one.